**`messages` on the requests after a restatement**

`messages` only grows at the end once a Claude API request has restated a setting after compaction (beta header `compact-2026-09-04`, on models with preserved thinking such as `claude-haiku-5-5`). That first request held the compaction block, any kept turns (the turns following the block), your `user` message, and a `role: "system"` message repeating an instruction, effort level or tool change. Later requests leave all of those entries as they are. New turns are added after the system message.